Session transcripts persist until a developer deletes them, since sessions in Claude Managed Agents are stateful resources. Zero data retention (ZDR) does not cover the product, apart from self-hosted Managed Agents under Legacy ZDR. Availability is beta on the Claude API, on Claude Platform on AWS and on Claude Models on Google Cloud (Anthropic managed), and the beta header is `managed-agents-2026-04-01`. These conditions apply to vaults, the Managed Agents feature for registering per-user credentials.